**`betas` in `anthropic_beta_bedrock_memory_store`**

`betas` is the single optional argument of the `anthropic_beta_bedrock_memory_store` data source, which the public beta Anthropic Terraform provider uses to retrieve a memory store (a named container for agent memories) on Amazon Bedrock. Its type is List of String. The values in the list are sent in the `anthropic-beta` header. They are additions: `managed-agents-2026-04-01` is always sent, and the provider's own `betas` are sent as well.

```
Optional
- betas (List of String)
```